**My wrapper around `claude -p` compares Claude Code version numbers to decide which protocol features it can use. Is there a better way?**

Yes, feature-detect with the `capabilities` array. The `system/init` event, which reports session metadata in Claude Code's `stream-json` output, carries an optional `capabilities` array of strings. Each string names a protocol behavior that this Claude Code version implements, such as `interrupt_receipt_v1` or `interrupt_cancel_queued_v1`.

Check whether the behavior you need appears in the array instead of comparing version strings. Write the check with two cautions in mind. The array is optional, so your code should cope with an event that lacks it. Your program should also ignore any values it doesn't recognize.